For webhook work on a travel booking site, one developer always runs the handler on a laptop and exposes it through ngrok. He intends to repeat the trick for a new service that approves or blocks his colleagues' Claude requests.

The tunnel won't carry traffic for Inference hooks, the Claude Enterprise feature in which Anthropic calls your AI security server and receives an allow or deny verdict. Reverse-tunnel hosts, meaning ngrok and similar tunnel services, are not supported as endpoints because Anthropic's network policy blocks them. Changing the handler code makes no difference to that block.

He should host the server on a domain his company controls, at a public `https://` URL on port 443. A TLS-terminating reverse proxy on such a host is one way to expose it. His administrator can then set the URL as the endpoint and run **Test connection**.